A policy-analysis app upgrades from Claude Fable 5.1 to Claude Fable 5.2. Its developer copies the old configuration over, then turns down the token-spending setting in hopes of shorter replies. The replies stay about as long.

That setting is the effort parameter, `output_config.effort` in the Messages API. On Claude Fable 5.2 and Claude Mythos 5.2, effort has barely any effect on reply length. Length and tone are changed through the prompt, so he should ask for brevity there.

The copied configuration also needs revisiting. He should run an effort sweep, testing the levels against his own evals, instead of inheriting the Claude Fable 5.1 values.

Whenever he runs at `high` or above, `max_tokens` should be large. It is a hard ceiling on total output, and thinking and response text both count against it.